A cURL response whose `has_more` isn't yet `false` means rows are still waiting, and stopping there leaves the report incomplete. The fix is to send the request again, unchanged except that `page` carries the `next_page` value just received, and to keep going until `has_more` is `false`. Developers using an SDK or the `ant` CLI get all pages without this loop. This is how pagination works for Claude Enterprise cost reports by claude.ai project and project tag (beta) in the Usage and Cost Analytics API.